**I'm new to Zoom's API and want to try the meeting lifecycle examples in the Zoom plugin for Claude. What do I need to have ready first?**

The meeting lifecycle examples in the Zoom plugin's rest-api skill, part of the anthropics/knowledge-work-plugins repository, list three prerequisites. You need a Server-to-Server OAuth token. You need the scopes `meeting:write` and `meeting:read`, which the plugin gives as the minimum. And you send requests to the base URL `https://api.zoom.us/v2`, so each endpoint path is appended to it. Reading a meeting, for instance, looks like this, with your token in place of `ACCESS_TOKEN`:

```bash
curl "https://api.zoom.us/v2/meetings/93123456789" \
  -H "Authorization: Bearer ACCESS_TOKEN"
```